**`data`, `starting_at` and `results` in a usage response**

`data` is the top-level list in a response from `usage_report/messages`, the usage endpoint of Anthropic's Admin API. Each item in it is a time bucket, one slice of the requested date range. A bucket has a `starting_at` timestamp marking its start and a `results` list with the usage entries for that slice. Taking the first ten characters of the timestamp gives the date. This Python loop walks the structure, with `response` as the parsed JSON:

```python
for bucket in response.get("data", []):
    date = bucket["starting_at"][:10]
    for result in bucket["results"]:
        print(date, result.get("output_tokens", 0))
```